# Worked Example: Two Automated Steps with Claude Code Action

A maintainer wants Claude Code Action (anthropics/claude-code-action), the action that runs Claude Code on GitHub, to carry out two jobs without anyone typing @claude. Both fit Automation Mode, also called agent mode, which is streamlined for automation and intended for automated PR reviews, scheduled tasks and workflow automation. The mode is covered in the project's experimental features documentation, which calls such features unstable, unsupported for production use, and subject to change or removal at any time.

**Job one: a dependency check.** The step supplies an API key and an instruction:

```yaml
- uses: anthropics/claude-code-action@v1
  with:
    anthropic_api_key: ${{ secrets.ANTHROPIC_API_KEY }}
    prompt: |
      Check for outdated dependencies and create an issue if any are found.
    # Automatically runs in agent mode when prompt is provided
```

The `prompt` input is what selects the mode. With it present, agent mode activates automatically on any GitHub event, and execution is direct, with no @claude mention required.

**Job two: a specialized review.** The maintainer wants finer control over a pull request review. For specialized use cases the action accepts the `claude_args` input, which fine-tunes its behavior:

```yaml
- uses: anthropics/claude-code-action@v1
  with:
    prompt: "Review this PR"
    claude_args: |
      --max-turns 20
      --system-prompt "You are a code review specialist"
    anthropic_api_key: ${{ secrets.ANTHROPIC_API_KEY }}
```

Here `claude_args` is a multi-line value with one flag on each line, `--max-turns 20` and then `--system-prompt "You are a code review specialist"`. Because this step also provides a `prompt`, it runs in agent mode like the first.